Permission to delegate leaves two matters open for a Claude API agent: how finely to split the task and how to raise the quality of the result. Anthropic's Python example of an orchestration mode (default fan-out to parallel subagents for a session) addresses both. It gives advice on sizing the fan-out, and it offers a verification wave, a completeness critic and multiphase sequencing as patterns the model can reach for. All of this text is written into the Workflow tool's description.